**Design note: physical quantities and units in MCP tools**

*Problem.* A tool on a Model Context Protocol (MCP) server may accept or return a number that stands for a physical quantity. The MCP Scientific Computing Interest Group, a community group for scientific and engineering use cases, treats the representation of such quantities as in scope. The topic covers units of measure, dimensional information, quantity kinds, and uncertainty in tool inputs and outputs.

*Goal.* With that information represented, agents and clients can establish guardrails that enforce physical constraints.

*Status.* A quantities extension, covering units, dimensions and semantics in tool schemas, is a discussion topic with the status Open on the group's initial agenda. The two other open topics are reproducibility, which concerns provenance and versioning metadata for computed results, and standards interoperability, which concerns relating MCP to existing scientific formats and vocabularies. The agenda is not exhaustive and will change as new interests appear.

*Possible implementation path.* The group lists the Interceptors Working Group as related. Interceptors are a potential way to validate correctness and normalize units between clients and servers. They are described as a potential path only, so a design should not assume that the approach has been settled.

*Constraint.* The group does not define unit systems. Unit systems, file formats and domain ontologies are maintained by existing standards bodies and communities, and designing them is out of scope. The question the group does take up is how MCP should relate to those established formats, vocabularies and ontologies instead of re-inventing them.